**I've built plenty of event-driven frontends, but this is my first Zoom Meeting SDK Web app. What does the Zoom plugin's runbook want from my event and state code?**

The Meeting SDK Web preflight runbook in the partner-built Zoom plugin for Claude lists three things to confirm. Meeting and session state changes should be correlated with participant identity and role, so you know who a change concerns. Reconnect and waiting-room transitions should be handled explicitly. Callback, promise and event handlers should be idempotent, meaning that running one again produces no additional effect, and the runbook's stated reason is to avoid duplicate actions. These checks form step four, "Confirm Event/State Handling."